**Several hits share one URL. Which one did Claude cite?**

*I send excerpts of the same manual as separate `search_result` blocks over the Messages API, so `source` is ambiguous.*

Use `search_result_index` from the `search_result_location` citation. It is a 0-based position among every `search_result` block in the request, counted in order of appearance across all messages and tool results. The second result sent is therefore index 1. Flatten the request into a list and look the citation up, shown here in Python with the messages as dicts:

```python
results = []
for msg in messages:
    if isinstance(msg["content"], str):
        continue
    for block in msg["content"]:
        if block["type"] == "search_result":
            results.append(block)
        elif block["type"] == "tool_result" and isinstance(block["content"], list):
            results += [b for b in block["content"] if b["type"] == "search_result"]

cited = results[citation["search_result_index"]]
```